**I picked a role to exclude from Inference hooks, but a teammate I meant to exempt is still being checked. What did I miss?**

Look at two conditions, because an exclusion applies only when both hold. The member must be set to **Custom roles**, and the member must be assigned one of the roles you chose for exclusion. A teammate who isn't set to **Custom roles** is not exempt. Neither is one who is set to **Custom roles** but hasn't been assigned a chosen role.

Exclusions are one of the gradual enforcement controls in Inference hooks, the Claude Enterprise feature that sends governed prompts to your organization's AI security server for an allow or deny verdict before inference runs.